**I assumed I'd need special instructions to get a schedule out of a model. What do I have to add so Claude Opus 5.6 will tell me how long a project takes?**

Nothing. Claude Opus 5.6 can estimate the duration of its own work without any prompt changes, so you can simply ask. The question can cover one task or an entire roadmap.

Two cautions apply. The estimates are rough. They also usually assume that the model itself does the work. If people on your team will carry out the tasks, state that in the prompt, for example: "Our engineers will do this work themselves. How long will the roadmap take?"